# What closes a placeholder: a reference for the Security posture check

A placeholder represents something that either your SIEM's stored Activity Feed data or the Security posture endpoint lacks when you compare the two through the Compliance API each day. How it closes depends on the decision table row that created it.

| Row | Situation | Key | How it closes |
| --- | --- | --- | --- |
| 10 | `attestation` present; no stored activity, or only older ones | Control and `attested_at` | Replaced by an activity whose `created_at` equals `attested_at`, or resolved after two runs in a row without the attestation |
| 9 | Stored `accepted_risk`; `attestation` `null`; `status` `passed`, `matches_profile`, or `exceeds_baseline` | Control | A newer activity arrives, the attestation shows, or two consecutive runs fit another row |
| 11 | Store lacks an attestation as Failed (`control_failed`) | Control | Same as row 9 |
| 15 | Attestation most likely cleared | Control | Same as row 9 |

Closing is not always final. A resolved row 10 placeholder is reopened, under its original key, when its attestation reappears.

An open row 9, 11, or 15 placeholder also quiets its control: you flag nothing more for that control until it resolves. One row 9 ending deserves attention. If the attestation shows as `failed_check_accepted_risk`, the accepted risk is in effect, so flag the resolution for review one time.

An event at the organization level closes placeholders from every row. When an organization that returned a 200 goes on to return a 404 on several runs in a row, resolve its placeholders and unresolved mismatches without review, regardless of why it stopped answering. Continue to call it, and reopen those items once it returns a 200.